**Finding newly registered request-signing keys**

Registering a request-signing key for an organization leaves a record in the Claude Compliance API activity feed. From it you can read whether the key started out `ACTIVE` or `PENDING` (`status`), whether its backing type is `IN_MEMORY` or `CLOUD_KMS` (`key_backing_type`), which signing algorithm it uses, such as `ecdsa-p256-sha256` (`algorithm`), and its tagged ID (`signing_key_id`). The type to filter on is `platform_signing_key_created`:

```
GET /v1/compliance/activities?activity_types[]=platform_signing_key_created
```